**Q: If I set `default_sonnet_model` to a 5.5 model in our Claude Security workflow, I can skip enabling Claude Sonnet 5 at our cloud provider, can't I?**

You can't. When the Claude Security Plugin's GitHub Action runs on a cloud provider, Claude Sonnet 5 has two jobs. It runs supporting steps, and it runs auto mode's classifier, the component that checks the commands the scan issues. The classifier needs Sonnet 5 even if the `default_sonnet_model` input names a 5.5 model. Sonnet 5 therefore remains one of the three models that the account must serve, along with Claude Fable 5.2 and Claude Opus 4.8.